# Which status code should an MCP webhook receiver return?

In the webhook mode of SEP-3415 (the MCP Events Extension, created 2026-10-05, status Final), the HTTP response to a delivery steers what the MCP server does next. By default, a non-`2xx` response leads to a retry with exponential backoff. Each event is retried independently of the others, so arrivals can be out of order. The receiver discards retried copies by the `webhook-id` header and sorts by the body's `timestamp` when order matters.

| Situation | Response | What the server does |
| - | - | - |
| The event is durably persisted or forwarded | `2xx` | Treats it as accepted and need not retry |
| The subscription `id` is not yet routable | `503` or `425 Too Early` | Redelivers after backoff |
| The event is stale or already processed, and a retry is unwanted | `410 Gone` | Stops retrying that delivery |

**Accepted.** An endpoint SHOULD NOT answer `2xx` early. The at-least-once guarantee ends at the endpoint, and an event lost after acknowledgement can be recovered only from the cursor (resume position) that the client last persisted.

**Not ready.** A delivery can reach a gateway before the subscribe response does. The signature can still be checked, because the client supplied the secret. Only the routing is missing, so the receiver SHOULD return one of the two retryable codes. The rule covers events and the `gap` and `terminated` control envelopes. It excludes the `verification` envelope, the challenge that the endpoint answers itself, which on a first subscribe always comes before the receiver has the `id`.

**Refused on purpose.** The server MUST treat `410`, as it does `413`, as a non-retryable failure for that single delivery. The subscription is unaffected, so `410` is not a way to unsubscribe. That is the job of `events/unsubscribe`.